Claude Sonnet 5.6 belongs to the current Claude lineup and has base prices of $2 per million input tokens and $10 per million output tokens. Its context window is 1M tokens, and its output on the synchronous Messages API can reach 128K tokens. The model uses always-on adaptive thinking, deciding for itself how much to think as steered by the effort parameter, which defaults to `medium` on the Claude API. October 2026 is its reliable knowledge cutoff.